A key-value server is scheduled for maintenance tonight, and Amara, the on-call site reliability engineer, wonders whether the code-review agents that save their conversations there will crash mid-task.

They keep working. In the Claude Agent SDK, a `SessionStore` adapter mirrors session transcripts to an external backend, but the Claude Code subprocess writes each entry to local disk first, and the SDK forwards it to the adapter's `append()` afterward. A store outage therefore doesn't interrupt the agent.

When a batch still fails after its retries, the SDK does four things: it logs the error, emits a `{ type: "system", subtype: "mirror_error" }` message into the iterator, drops the batch, and continues the query. Amara's agents will finish their reviews, but batches dropped during the maintenance window will be missing from the store.